**Two engineers discuss a retry loop for inclusion proofs**

Mara and Deniz were building a job that fetches a Merkle inclusion proof for each Access Transparency event from the transparency log, a beta Compliance API feature. The proof ties an event to a checkpoint, the log's signed commitment to its entries.

**Mara:** My table is keyed on activity ID. Can I pass that to `GET /v1/compliance/transparency_log/inclusion`?

**Deniz:** That endpoint has no activity ID lookup. It takes a required integer `leaf_index`, zero or greater, plus an optional `organization_id` string. The Activity Feed puts the value on the event as `transparency_log_leaf_index`. Store it, and store the event bytes too, because those are what you check the proof against.

**Mara:** The newest event returned `404`. Should that page someone?

**Deniz:** Not yet. A `404` says the latest published checkpoint doesn't cover that position. You read the index off a served event, so it's transient: a covering checkpoint is published shortly. Wait briefly and retry.

**Mara:** Then I'll retry every `404` until it succeeds.

**Deniz:** That could loop forever. Any uncovered position gets the same `404`, including an index the feed never served, and nothing promises a checkpoint will ever cover that one. The response won't say which case you hit, so the job has to know where its index came from. Every log endpoint also returns `404` until your organization's first event is recorded after enablement.

**Mara:** What about `400`?

**Deniz:** That means `leaf_index` was missing or wasn't a non-negative integer. Fix the request.